**Q: New to Claude Managed Agents. I created a memory store in Python. How do I get my agent to use it?**

Pass the store in `resources` when you create the session. With the Python SDK, given existing `agent`, `environment` and `store` objects:

```python
session = client.beta.sessions.create(
    agent=agent.id,
    environment_id=environment.id,
    resources=[
        {
            "type": "memory_store",
            "memory_store_id": store.id,
            "access": "read_write",
            "instructions": "User preferences and project context. Check before starting any task.",
        }
    ],
)
```

`memory_store_id` takes the store's `memstore_...` ID. The `access` value shown is the default, and `instructions` is optional guidance for this session. Memory stores are in beta, and session endpoints, including this attachment, use the `managed-agents-2026-04-01` beta header. Enable the agent toolset when creating the agent, because it's required for the agent to work with a mounted store.